# Worked example: following one request out of a Firecracker microVM

An Agent SDK application (the same path applies to Claude Code) runs inside Firecracker and needs to call an authenticated external API. Firecracker is built for lightweight microVM isolation. It can boot a VM in under 125ms with less than 5 MiB memory overhead, and it leaves out unnecessary device emulation to reduce attack surface.

**1. The agent builds the request.** It attaches no credentials, because it has none. This is the proxy pattern, the recommended way to grant access to APIs, repositories or cloud services: the secret stays with a proxy outside the agent's security boundary.

**2. The request leaves the VM.** There is no external network interface to use. All traffic goes over `vsock` (virtual sockets) to the proxy on the host.

**3. The proxy checks the destination** against its allowlist of permitted endpoints.

**4. The proxy adds the credentials** and forwards the request to its destination. For an HTTPS service, modifying the request requires the proxy to terminate TLS.

**5. The proxy can log the request** for auditing.

At no step does the agent see the real credential. If many such microVMs run, the credential is still stored in one secure place rather than copied to each agent.

**Filling the proxy role.** You can write your own or adopt an existing one:

| Need | Existing proxy |
| - | - |
| Production-grade proxy that adds auth headers | Envoy Proxy, with `credential_injector` |
| Inspecting and modifying HTTPS by terminating TLS | mitmproxy |
| Caching with access control lists | Squid |
| LLM gateway with credential injection and rate limiting | LiteLLM |